**Updating a control's status after fixing the problem**

Last month an engineer on a warehouse inventory tool marked a security control as Failed in claude.ai and wrote a long explanation. The issue is now fixed, and she wants to change the status to Completed. She wonders whether the earlier status and explanation will survive.

On the Security posture page in claude.ai, she changes the status by attesting again. An attestation records how the organization stands on a control, and Anthropic stores the latest one as fields plus a comment, the written answer saved with it.

If the save is not refused, the fields are replaced, including the value, the time, and the account of the person who attested. The comment has three possible outcomes: it is kept, replaced, or deleted. She cannot count on the old explanation remaining, so she copies it before attesting again.